# Worked example: reading a Claude Code plugin directory

Suppose a colleague sends you a Claude Code plugin named `my-plugin`. Its layout tells you what you will get once it loads.

```
my-plugin/
  .claude-plugin/plugin.json
  skills/review/SKILL.md
  agents/reviewer.md
  hooks/hooks.json
  .mcp.json
```

Begin with `.claude-plugin/plugin.json`. This JSON file is the manifest, which plugins usually include. It sets the name, here `my-plugin`, and may add a version, a description, and other metadata.

Next comes `skills/review/SKILL.md`. In your session this skill runs as `/my-plugin:review`. The file `agents/reviewer.md` defines a subagent to which Claude can delegate. The full text of the skill or the agent loads into Claude's context only when it is used.

The hooks in `hooks/hooks.json` run on lifecycle events in Claude Code. Finally, `.mcp.json` adds an MCP server that gives Claude tools. How much a plugin's MCP servers add to context per turn follows MCP tool search.

One component type absent from this layout is a hooks module, meaning hooks written as JavaScript functions. A hooks module can also draw panes and add commands. Had `my-plugin` included one, it would be called a mod, and some mods come built into Claude Code.

None of the four components in `my-plugin` depends on being in a plugin, since skills, subagents, hooks, and MCP servers all work standalone. If the review skill were the only piece you wanted, a skill saved in `~/.claude/skills/` would be available in every project on your machine.